A plain WebSocket listener on the MCP tunnel proxy does not mean a server certificate is unnecessary. TLS runs within that WebSocket stream, and it needs a certificate whose SAN (subject alternative name) includes the wildcard `*.<tunnel-domain>`. Under manual provisioning of Anthropic's Helm chart, generating that certificate is the operator's job. Claude Platform, where MCP tunnels are in research preview, calls this layer inner TLS.